Changing a single detail of a registered end customer on the Claude platform does not require resending the whole record, because fields left out of the call stay as they are. This partial-change behavior belongs to the User Profiles API endpoint named Update User Profile, which is a POST to the path of the individual profile:

```
POST /v1/user_profiles/{user_profile_id}
```